**Is `cost_code` open for members to use on a session?**

An admin planning a cost report on chat and session tags may first want to know whether members are able to apply `cost_code` at all. The answer requires an Enterprise Admin API key that has the `read:project_tags` scope. With that key, call List Project Tag Keys and look at the tag's `allow_on_chats_and_sessions` value (java, php: `allowOnChatsAndSessions`; csharp, go: `AllowOnChatsAndSessions`); `true` means that members can put the tag on chats and sessions. The report itself comes from Claude Platform's beta Usage and Cost Analytics API (header `analytics-usage-cost-2026-08-24`).